**Q: We already collect telemetry from our Claude Desktop deployment on a third-party cloud. If I set up Cowork project tags, am I right that the tag data arrives at our own collector alongside usage?**

That's right. After you define your tags with the `usageTags` key in the Claude Desktop configuration, your organization's telemetry collector receives each Cowork project's tag values together with that project's usage. A project with a client tag filled in, for example, has that client value sent with its usage. These labels are called Cowork usage tags, and Anthropic announced them on December 8, 2026 as a beta for organizations running Claude Desktop on a third-party cloud.